# How to List a Workspace's Rate Limits on Claude Platform on AWS

These steps build a curl call to the Claude API's List Workspace Rate Limits endpoint for Claude Platform on AWS. The call uses AWS credentials and no Anthropic API key.

1. **Put the region in the host.** The URL starts with `https://aws-external-anthropic.$AWS_REGION.api.aws`, followed by `/v1/organizations/workspaces/$WORKSPACE_ID/rate_limits`. `$WORKSPACE_ID` is the ID of the workspace whose limits you want to read.
2. **Turn on signing.** SigV4 is AWS's request-signing scheme. Pass curl `--aws-sigv4 "aws:amz:$AWS_REGION:aws-external-anthropic"`. The region shows up here a second time, and the last field is the service name, `aws-external-anthropic`.
3. **Supply the key pair.** Use `--user "$AWS_ACCESS_KEY_ID:$AWS_SECRET_ACCESS_KEY"`, with a colon between the access key ID and the secret access key.
4. **Add the session token.** It travels separately from the key pair, in the header `x-amz-security-token: $AWS_SESSION_TOKEN`.
5. **Add the workspace header.** Send `anthropic-workspace-id: $ANTHROPIC_AWS_WORKSPACE_ID`. This header accompanies the `$WORKSPACE_ID` in the path, and the two use different variables.

Assembled, with the version header included, the command reads:

```bash
curl https://aws-external-anthropic.$AWS_REGION.api.aws/v1/organizations/workspaces/$WORKSPACE_ID/rate_limits \
    -H 'anthropic-version: 2026-10-21' \
    --aws-sigv4 "aws:amz:$AWS_REGION:aws-external-anthropic" \
    --user "$AWS_ACCESS_KEY_ID:$AWS_SECRET_ACCESS_KEY" \
    -H "x-amz-security-token: $AWS_SESSION_TOKEN" \
    -H "anthropic-workspace-id: $ANTHROPIC_AWS_WORKSPACE_ID"
```

Six shell variables need values before you run it: `AWS_REGION`, `WORKSPACE_ID`, `AWS_ACCESS_KEY_ID`, `AWS_SECRET_ACCESS_KEY`, `AWS_SESSION_TOKEN` and `ANTHROPIC_AWS_WORKSPACE_ID`. Since the command sets no query parameters, the result covers only the groups and limiter types that have a workspace-level override.